An install that exits `1` with output saying the command was only displayed has been refused by Claude Code. This happens with `claude plugin install` when three conditions meet: the plugin's install command needs confirmation, stdin or stdout isn't a TTY, and no acceptance flag was given. The two flags that accept the displayed command are `-y`, which doesn't work inside a Claude Code session, and `--accept-command <sha256>`, which needs v2.1.271 or later.